**Keeping the detail reachable from a one-view diagram**

A reader looking at a process in a single view may still need the specifics of one phase: what qualifies a customer for it, which activities and deliverables it involves, what commonly goes wrong, what drives success, how long it takes and which resources it needs. An interactive flowchart made by Claude can hold that documentation behind each phase. The phases appear as clickable cards, and selecting one opens its details.